**My `except anthropic.APIStatusError` block has a branch for cut-off answers, and it has never run, even though Claude's replies clearly get clipped. Bug in the SDK?**

It isn't a bug. Reaching your `max_tokens` limit doesn't fail the request, so the Anthropic Python SDK returns the response normally. Truncation is reported through `stop_reason` on that successful Messages API response, and you test it after the call returns:

```python
try:
    response = client.messages.create(
        model="claude-opus-5-6",
        max_tokens=1024,
        messages=[{"role": "user", "content": "Summarize the history of chess"}],
    )
    if response.stop_reason == "max_tokens":
        print("Response was truncated")
except anthropic.APIStatusError as e:
    print(e.status_code)
```

Move your truncation branch up next to the call. Reserve `anthropic.APIStatusError` for requests that really failed with a 4xx or 5xx status, such as 429 for a rate limit.